**Q: My colleague says Brand Voice's discover-brand skill won't run unless we create a settings file first. Is that so?**

Your colleague is mistaken, because the file is optional. The discover-brand skill tells Claude to read `.claude/brand-voice.local.md` if it exists. From it Claude is to extract the company name, which platforms are enabled, the search depth preference (standard or deep), the max sources limit, and any locations listed under "Known Brand Materials". When there is no settings file, discovery goes ahead with defaults: all connected platforms are used, at standard search depth.